# Decision guide: which extra read permissions to add

Beyond its pre-selected permissions, the Microsoft 365 connector for Claude Desktop offers six more read permissions under **Access** on the **Microsoft 365** card of the Claude for Government Config page. Choose by what members ask Claude to do, and approve each choice on the Microsoft Entra app registration as well.

| Members want Claude to | Select |
| - | - |
| Interpret dates in their local time rather than UTC | `MailboxSettings.Read`, which reads the member's mailbox time zone |
| Find a colleague by name or email address | `People.Read` |
| List their teams in Microsoft Teams | `Team.ReadBasic.All` |
| List the channels in those teams | `Channel.ReadBasic.All` |
| Search messages across Teams chats and channels | `ChannelMessage.Read.All` |
| Read meeting transcripts | `OnlineMeetingTranscript.Read.All` |

**Check app versions.** Two rows do more on newer releases. `People.Read` shows contact details only on Claude Desktop 19.9903.0 or later. `ChannelMessage.Read.All` lets Claude read channel messages only on Claude Desktop 1.49585.0 or later.

**Sequence the last two rows carefully.** `ChannelMessage.Read.All` and `OnlineMeetingTranscript.Read.All` always need the **Grant admin consent** step in Entra, in which an administrator approves permissions for the whole Microsoft tenant. The tenant's user-consent policy doesn't change this. If either permission is requested before that step is complete, sign-in fails for every member, so get the consent first and select the permission afterward.

**Skip channel access when chats are enough.** Members who only need their Teams chats can go without `ChannelMessage.Read.All`. The Default permission `Chat.Read` still lets Claude list and read the member's chats.